Claude Managed Agents carries no additional charge on Amazon Bedrock, according to Anthropic's public preview announcement. Customers pay existing Amazon Bedrock pricing for Claude model usage, which includes their agents' usage. They also pay existing pricing for the AWS resources that their agents use. All of it is billed through the customer's AWS account.